In Claude Managed Agents, `user_location` is an object on the `web_search` tool entry with `"type": "approximate"` and four optional fields: `city`, `region`, `country` and `timezone`. At least one of the four must be present. `country` is a 2-letter uppercase ISO 3166-1 code, and `timezone` is an IANA time zone name. The setting applies to `web_search` only, not to `web_fetch`.

```json
{
  "type": "web_search",
  "name": "web_search",
  "enabled": true,
  "user_location": { "type": "approximate", "country": "US", "timezone": "America/Los_Angeles" }
}
```